**`Compliance.Review.Cases.Get` and `.List` (Anthropic Go SDK, beta)**

`client.Beta.Compliance.Review.Cases.Get` fetches one compliance review case. It takes a context, a `caseID` string and `anthropic.BetaComplianceReviewCaseGetParams`, calls GET /v1/compliance/review/cases/{case_id}, and returns `*anthropic.BetaComplianceReviewCase`. `client.Beta.Compliance.Review.Cases.List` takes a context and `anthropic.BetaComplianceReviewCaseListParams`, calls GET /v1/compliance/review/cases, and returns `*pagination.PageCursor[anthropic.BetaComplianceReviewCase]`. An error accompanies each result.

```go
var query anthropic.BetaComplianceReviewCaseGetParams
reviewCase, err := client.Beta.Compliance.Review.Cases.Get(ctx, caseID, query)

var params anthropic.BetaComplianceReviewCaseListParams
page, err := client.Beta.Compliance.Review.Cases.List(ctx, params)
```